The first moments after startup matter when a self-hosted Claude Managed Agents server runs on a restored database, because it can immediately use whatever secrets the backup contained. Some of those may be values you retired later. Go through the changes made since the backup was taken, and for every vault credential that was swapped out or deleted, revoke the older version at its issuing service. This is the restore step called revoking outdated credentials.